**Q: If Eon flags malware on one of our protected resources, the Claude plugin can help plan a restore to a clean state, can't it?**

Yes, that is the role of the `ransomware-remediation` skill in the Eon plugin, listed in the Claude marketplace. It does two things. First, it investigates ransomware, malware, and data-anomaly findings on Eon-protected resources. Second, it builds a remediation playbook to restore the affected resources to their last verified-clean recovery point. Despite its name, the skill is not limited to ransomware, since malware and data anomalies are in scope too. Its stated scope is resources that Eon protects, and the restore target is specifically the last recovery point verified as clean.